Use of the token counting API comes before the real request: it estimates how many tokens your messages will use, so you can compare that number with the Claude model's context window. The window is up to 1M tokens depending on the model, and it has to hold the conversation history plus the new output that Claude generates. Leave room for that output when you read the estimate.